**Q: Our container scans bury us in alerts, and I doubt most of them are real. Does Kai have any concrete results for that kind of noise?**

Yes. The Kai case study on claude.com describes a Global 1000 company with 2.5 million Software Composition Analysis (SCA) findings drawn from 5,000 container images. Kai's security platform, which uses Claude as its analysis layer, processed all of them in under an hour. It eliminated 99.5% as false positives, and the true findings were auto-remediated. According to the case study, the triage work that Kai absorbed saved roughly 3 million engineering and security hours annually. These figures describe that one customer.